**How to check your code with `/security-review` in Claude Code**

The `/security-review` command runs a security analysis directly from Claude Code, so you can check your work before you commit it.

**1. Get the latest version.** Start from the newest release of Claude Code. It updates itself automatically so that you have the latest features and security fixes, and you can also update by hand:

```
claude update
```

**2. Open a session in your project.** You have two options. Use the "Code" tab of Claude Desktop, or go to the project directory in a terminal and run:

```
claude
```

**3. Run the command inside the session.**

```
/security-review
```

**4. Read the findings.** Claude analyzes the codebase and identifies potential security concerns. Each issue comes with a detailed explanation, which you should review.

**5. Ask for fixes.** Once vulnerabilities have been identified, you can ask Claude to implement the fixes directly. The review stays inside your development workflow, and the problems get handled at the point when they are easiest to resolve.

**6. Adapt the command if needed.** `/security-review` can be customized for your specific needs. The configuration options are documented in the GitHub repository `anthropics/claude-code-security-review`.

Keep your manual code reviews in place, since the command is a complement to them.